**Q: Hi! Every user of my grammar-checking app gets the same huge style guide as Claude's system prompt. How do I tell the Claude API to cache it?**

Write `system` as a list of text blocks and attach a `cache_control` marker to the last one. In the request JSON:

```json
"system": [
  {"type": "text", "text": "<large shared prompt>", "cache_control": {"type": "ephemeral"}}
]
```

Your style guide goes where the placeholder is. The marker is called a breakpoint, and it sets the end of the prefix that prompt caching stores. If you split the guide over several blocks, the marker belongs on the final block. Any tools you send render before `system`, so they are cached along with it. Keep the guide byte-identical across requests, since a single changed byte invalidates the breakpoint.